Granting access to a proxy's identity can be limited to the one path that needs it, and that limit is chosen for security reasons. An example: a deploy system's webhook calls get 403 because the receiver sees the forwarding proxy, which has no grant, so the proxy is granted the webhook path alone. That resolution belongs to the fictional incident INC-142, told in the deploy-rollout triage reference of the On-Call Kit from Anthropic, which says the narrow scope was not a matter of convenience.